**Q: What can Claude actually touch when people say it "uses a computer", and what kind of machine should it be pointed at?**

Computer use on the Claude API gives Claude three channels into a desktop environment: it sees the screen through screenshots, and it acts through the mouse and the keyboard. Your application carries out each action that Claude asks for.

The machine has to be a sandbox. A sandboxed computing environment is a requirement of computer use, and typical choices are a dedicated virtual machine or a container running with minimal privileges. Set up one of those for the agent, give it only the rights the task calls for, and have your code take screenshots and perform clicks and keystrokes there.